Hiro's team launches Claude Code from their TypeScript Agent SDK service through a shell wrapper. After a colleague edits the wrapper and the launch options, every session dies at startup.

Two `startup_failure_reason` values on the result message concern what travels over stdin. `initialize_not_first` (Claude Code v2.1.317 or later) means the first line on Claude Code's stdin wasn't the expected `initialize` control request. A wrapper script that starts Claude Code must pass stdin through unchanged. `initialize_fields_not_delivered` (Agent SDK v0.3.345 or later) means Claude Code couldn't use the settings the SDK sent over stdin, such as when `settingsDelivery` is `'initialize'` and `--settings` is also passed in `extraArgs`.

The field itself needs Agent SDK v0.3.274 or later. Hiro sets `CLAUDE_CODE_STARTUP_FAILURE_RESULTS` to `1` in the `env` option to receive every reason, then checks the wrapper or the options accordingly.